To save time later, an operations engineer at a network-monitoring vendor proposes registering every one of the company's Google Cloud projects with Anthropic in one afternoon, including a sandbox used by interns. A colleague hopes that this will also unlock an Anthropic program that the company hasn't yet applied for.

Both ideas misread linked cloud accounts, which are AWS accounts, Google Cloud projects, or Azure subscriptions that an organization has proved it administers. A link grants no approval: the organization still needs approval for each Anthropic program, requested in the Verification Portal, and some programs have access levels that you turn on for each account. The reverse also matters. Programs that the company is already approved for can apply as soon as an account is linked. The engineer should link only the projects meant to have those programs and leave the intern sandbox out.